Every time Lucas needs a protein record or a paper abstract, he copies it from his browser and pastes it into his Cowork task. He is a biochemist using Claude Science (beta), Claude's set of scientific research tools, in the Claude desktop app. His organization has zero data retention for Claude Code, so he works in Cowork rather than chat.

Claude Science in Cowork can use PubMed, UniProt, and other research sites once an Owner allows it, in this order:

1. Turn on **Allow network egress** in **Organization settings > Capabilities**.
2. Add the sites from **Science sites** in **Organization settings > Claude Science**.

The second step puts those sites on the organization's allowed domains. The Owner should weigh the consequence first: Claude can then send data to those sites, and some of them can pass that data on.